**A 400 error caused by a leftover streaming header**

Requests that pair `computer_toolset_20260801`, Claude's computer use toolset, with the beta header `fine-grained-tool-streaming-2025-05-14` fail with status 400. Deleting the header clears that error but has a quiet side effect: user-defined tools lose fine-grained streaming, and the Claude API reports nothing about it. To keep the behavior, mark every user-defined tool that depends on it with the replacement field, `eager_input_streaming: true`.